A bus driver with a sore tooth tells his agent, "send a note to my dentist about my tooth pain." He wonders whether mentioning a health problem will trigger an extra round of confirmations.

It generally won't. Claude Duet, Anthropic's agent that acts on a user's behalf, runs automated checks on messages and sorts sensitive information into two tiers. Private information such as health or finances falls under "Needs consent to share," which means Claude Duet shares it only if the user has explicitly approved it. A user's own request counts as consent, so the driver's instruction generally doesn't need additional approval.

The other tier, "Never share," works differently. It covers things like sign-in credentials and government ID numbers, which Claude Duet is instructed not to share even when asked.